**Q: Can I tell Anthropic about someone marketing its shares? And can I use the same address for a question about my Claude account?**

Yes to the first question and no to the second. Anthropic has an email inbox for concerns about anyone claiming to sell Anthropic stock or marketing access to Anthropic equity. The address appears in Anthropic's Help Center article titled "Unauthorized Anthropic stock sales and investment scams." That inbox is monitored only for emails related to stock inquiries, so an account question doesn't belong there. If you believe a stock scam has targeted you personally, also consider contacting local law enforcement or your securities regulator, and consult a qualified financial advisor or attorney before making any investment decision.